Before a supplier review, Gareth, a procurement officer, asks Claude a dozen separate questions and pastes the answers and links into a document himself. What he wants is one write-up that shows where its information came from.

Research does this job. For third-party (3P) deployments, Claude Desktop v20.24353.0 (2027-01-05) added it to the + menu in the Claude tab. Gareth picks Research there and describes his topic, and Claude writes a report with sources. The option depends on his setup: it is offered where web search or a remote connector is available.

The cost is worth knowing before he runs many of them. One report can take dozens of model requests, and these count toward his organization's token limit.